**`permission_error` means my key is bad, right? So a 401?**

*I mapped `"permission_error"` to 401 in my lookup table for Claude API failures and tell users to re-enter their key. A colleague says that's wrong but couldn't remember why.*

Your colleague is right. In the Claude API, `"permission_error"` is an HTTP 403 response, meaning the request is not allowed for this credential. The 401 status pairs with `"authentication_error"`, which covers an invalid or missing API key. Neither one is retryable.

The corrected rows for that part of your table are 401 for `"authentication_error"`, 402 for `"billing_error"` and 403 for `"permission_error"`. If you prefer catching classes, a 403 raises `PermissionDeniedError` in the Python, TypeScript and Ruby SDKs, and `PermissionDeniedException` in Java and PHP.